**Where is the error when I list batches?**

*I've written Go for years, so out of habit I typed `iter, err :=` in front of `ListAutoPaging` for Claude Message Batches. It won't compile. How am I supposed to detect a failure?*

`client.Messages.Batches.ListAutoPaging` in the Claude Go SDK has a single return value, the iterator, so there is no second variable to assign. The error lives on the iterator, and you ask for it with `iter.Err()` once the `iter.Next()` loop has finished:

```go
iter := client.Messages.Batches.ListAutoPaging(ctx, anthropic.MessageBatchListParams{Limit: anthropic.Int(20)})
for iter.Next() {
    fmt.Println(iter.Current().ID)
}
if err := iter.Err(); err != nil {
    log.Fatal(err)
}
```

This differs from `New`, `Get` and `Cancel`, which each return a batch and an error together. It matches `ResultsStreaming`, where you call `stream.Err()` after the loop.